Inclusion and consistency proofs, checked on an organization's own infrastructure, let it test whether its record of access by Anthropic personnel is intact. The proofs belong to a signed, append-only record of the organization's Access Transparency events, the same events delivered through the Compliance API Activity Feed. Each event recorded after that record is created gets committed to it. Anthropic calls it the transparency log, and it is in beta.